Kodif's engineers particularly valued Claude's prompt improvement capabilities, according to Anthropic's case study of the customer support automation company. These capabilities help optimize and refine prompts automatically. The engineering team also noted that Claude can recommend improvements to prompts, which they saw as raising quality further. Kodif uses Claude in Amazon Bedrock, and the version its CEO named when explaining the choice was Claude 3.5 Sonnet.